# Running code when a subagent begins or picks up work

To react whenever a Claude Code subagent gets going, you need an event that covers more than first creation. A fresh spawn through the Agent tool counts, and so does Claude resuming an earlier subagent. In an agent team, every new message that an in-process teammate handles counts as well. The event covering all three is `SubagentStart`. One exception applies to the built-in `web-fetch` subagent, where hooks set outside managed settings don't run for this event.